An analyst covering a chip maker is unsure where the official announcement of last quarter's results lives and how to be sure it is the right one. The workflow of the earnings-analysis skill, in the earnings-reviewer plugin of Anthropic's financial-services repository, says the earnings press release is usually on the company's investor relations site under "Press Releases" or "News", in PDF or HTML form.

Suggested searches include "[Company name] latest earnings" and "[Company name] Q[X] [Year] earnings results". Finding a link is not enough. The skill tells Claude to read the actual document to confirm the quarter and take the reported numbers from it, and to check that its date matches the release date identified in Step 1 of the workflow, which should fall within the last 1-3 months.